A logistics company runs a route-planning assistant on Amazon Bedrock and may move it to another cloud. The lead developer wants long chats summarized while recent reasoning survives, and asks where that works.

The feature is compaction with preserved thinking: the API writes a summary of older turns, and thinking blocks in the turns kept after it can stay valid. It is in beta under the `compact-2026-09-04` beta header on five platforms: the Claude API, Amazon Bedrock, Claude Platform on AWS, Claude Models on Google Cloud (Google managed) and Microsoft Foundry.

The supported models are:

- claude-fable-5-2 and claude-fable-5-1
- claude-mythos-5-2 and claude-mythos-5-1
- claude-opus-5-6 and claude-opus-5-5
- claude-sonnet-5-6 and claude-sonnet-5-5
- claude-haiku-5-5

The team can pick one of these models and use the beta on Bedrock today or on any of the other four platforms after a move.